Twelve days of espresso cups remain at Omar's restaurant supply business, which sounds comfortable until he remembers that his supplier takes three weeks to deliver. He wants to know which products he can still save.

The inventory-planner skill in Anthropic's Small Business plugin compares days of cover (how long current stock lasts) against the vendor's lead time (how long an order takes), because what matters is whether there is still time to order. Each item gets one of four statuses:

- **Past the point of no return:** lead time exceeds days of cover, so the item is already going to stock out, and Claude says so plainly.
- **Order now:** cover is within lead time plus a safety buffer.
- **Order soon:** comfortable, but on the next cycle.
- **Fine:** no action.

With 21 days of lead time against 12 of cover, the cups are past the point of no return.